On Friday afternoons a football statistics site produces previews for all ten weekend matches. Its developer sends the ten Claude API requests simultaneously, each starting with an identical season dossier, and expects to pay full price for the dossier once. The bill shows it charged in full ten times.

Prompt caching lets a request reuse a prefix, the byte-identical opening part of a prompt, that an earlier request stored at a `cache_control` marker. The stored entry turns readable only after the first response begins streaming. Ten requests launched at the same instant are all still writing, so none can read another's entry, and caching saves nothing among them. The same holds for any N parallel requests. The remedy is to send one preview first, wait for its first streamed token, and then release the other nine.